A contributor keeps seeing one kind of configuration pass planning and then fail when it is applied. He wants users to hear about the mistake sooner, but he worries that rejecting more configurations counts as breaking them.

REVIEW.md, the review instructions of the Anthropic Terraform provider, has an allowed case for this, called an error moved from apply to plan. A new plan-time error, raised from a validator, `ValidateConfig` or `ModifyPlan`, is allowed when every plan it rejects is one whose apply already fails on the base branch, which review treats as released. Nobody had that configuration working, so users only learn of the failure earlier.

The change has a cost. A `terraform plan` gate that passed now fails, and the error holds up the rest of the workspace until the configuration is fixed. REVIEW.md accepts that cost because the apply behind the plan never succeeded.